**Q: I'm just getting started with Claude and found the anthropics/courses repo on GitHub. There's something called "Anthropic API fundamentals" in there. What is it, a video series or something I read?**

It is a series of notebook tutorials. "Anthropic API fundamentals" covers the essentials of working with Claude models and the Anthropic SDK, such as getting an API key, working with model parameters, writing multimodal prompts and streaming responses.

Anthropic's anthropics/courses repository contains five courses, and this is the one that Anthropic suggests completing first, ahead of the prompt engineering interactive tutorial, real world prompting, prompt evaluations and tool use. The repository notes that its courses often favor Claude 3 Haiku, described there as the lowest-cost model, to keep API costs down for students, and that other Claude models can be used instead.